Before a planning meeting, a director of business intelligence has to decide how much of Anthropic's self-service analytics setup to copy. Anthropic's data team says in its June 2026 article that not all of its practices will be appropriate for every data team, and it recommends aligning with the organization on five questions. How important is a correct answer today versus in the future? How is the complexity of the business expected to change over time? How technical is the intended audience of the output? How much is the company willing to spend for improved accuracy? What is its comfort around access controls and internal data privacy? The team presents these as principles that affect the approach, so the director can settle them with colleagues before choosing what to build.